**`OTEL_LOG_ASSISTANT_RESPONSES` and background agents**

`OTEL_LOG_ASSISTANT_RESPONSES` set to `0` also covers the final response of a background agent in the OpenTelemetry export of Claude Desktop on third-party (3P). When an agent that Claude runs in the background finishes, Claude Code hands its final response back to the conversation as a prompt. The `user_prompt` event for that prompt holds `<REDACTED>` instead of the text, and so does the prompt's trace span when traces (beta) are on. Before Claude Desktop 5.11492.5, the collector can receive the text in both the event and the span. In Auto mode, agent responses travel as tool inputs instead.